Matter workspaces, the feature of Anthropic's claude-for-legal product-legal plugin that keeps each client's or engagement's context separate, are off by default. In-house users run at practice level only and do not deal with them. The feature turns on in one of two ways: at cold-start, the plugin's first-run interview, for users in private practice, or through an edit to the `## Matter workspaces` section of the practice-level CLAUDE.md file.